Each morning a ski resort's Go job uploads its trail report to the Claude API. The report lives at `/srv/reports/north/trails.json`, and the developer wonders whether that whole path becomes the upload's name and needs trimming by hand.

No trimming is needed. In the Anthropic Go SDK, upload parameters are typed as `io.Reader`, and the SDK looks for a `Filename()` or `Name()` method to choose the multipart file name. A file returned by `os.Open()` has `Name()`, and the SDK sends only the part of the path after the last `/`. Here that is `trails.json`.

```go
file, err := os.Open("/srv/reports/north/trails.json")
if err != nil {
	panic(err)
}
defer file.Close()
fileMetadata, err := client.Files.Upload(context.TODO(), anthropic.FileUploadParams{
	File: file,
})
```

The content type is decided separately: `application/octet-stream`, unless the reader has a `ContentType()` method. To choose both values, wrap the file as `anthropic.File(file, "trails.json", "application/json")`.